A nonprofit treasurer opens last week's grant budget and finds his previous chat with Claude already on screen, though he wanted a clean start. Later he saves a copy for the next grant cycle, opens it, and the chat does not load by itself.

Claude for Excel treats the two files differently. When he opens the Claude pane in a workbook where he has used it before, it reopens his most recent conversation in that workbook and shows a notice saying so. Selecting New chat starts a fresh conversation.

In a copy of the workbook, or the same workbook under another name or in another folder, the pane offers that conversation instead of reopening it. Selecting Continue brings it back. So he picks New chat in the original budget, and Continue in the copy when he wants last week's discussion alongside the new figures.